**`fine-grained-tool-streaming-2025-05-14` and the computer use toolset**

The `fine-grained-tool-streaming-2025-05-14` beta header cannot be combined with `computer_toolset_20260801`, Claude's computer use toolset: a request that sends both returns a 400 error. Replace the header with a field on each user-defined tool that needs fine-grained streaming:

```json
"eager_input_streaming": true
```

Removing the header without adding the field raises no error, but fine-grained streaming turns off.